The vault reference in Claude Managed Agents (beta) is a per-session parameter. A vault holds the credentials associated with one end user, and the reference to it is supplied when a session is created. This placement splits responsibilities between two resources: the `agent` resource is the level at which you manage your product, and the `session` resource is the level at which you manage your users.